**What counts toward a workflow run's lifetime limit**

The lifetime limit applies to each workflow run in Claude Managed Agents (beta), and the agent can set it at the moment it starts the run. A workflow run is the execution of a program the agent wrote to run many agents. Two kinds of time that involve no work still count: time the run waits on your client, and time it spends paused. A run left paused can therefore end with `timeout_error`.